Connecting an app to Claude, such as Spotify or AllTrails, grants Claude access to that app on the person's behalf. Three limits come with the connection. Data from the app is not used to train Claude's models. The connected app has no view into the person's other conversations with Claude. The person can also end the connection by disconnecting the app at any time.